**We reach Claude through a cloud provider. I assumed thinking-block prefix checks were a beta limited to the first-party API. True?**

That assumption is wrong on both counts. The prefix check, which compares the `system`, `tools`, and earlier messages ahead of each returned thinking block on models with preserved thinking (Claude Sonnet 5.6, for example), has stable status rather than beta. It is stable on the Claude API and also on Amazon Bedrock, including bedrock-runtime. The same holds for Claude Platform on AWS, for Microsoft Foundry, and for Claude Models on Google Cloud in both forms, Anthropic managed and Google managed. Routing traffic through any of these platforms doesn't put you outside the feature.